Saving a skill, changing a scheduled task and requesting a folder kept their approval card in Cowork on Windows, but not on macOS or Linux, after Claude Desktop v6.28899.2 shipped on 2026-11-19. One limit stayed in place: folders beyond `allowedWorkspaceFolders` were refused as before. In third-party (3P) deployments with `autoModeEnabled` set to `true`, the decision on those three actions passed to the safety check of Auto mode.